**After breaking a Keycloak setting on purpose and seeing the expected error, can I move straight on to the next one? This is for self-hosted Claude Managed Agents grants.**

Two steps remain first: undo the change, and confirm that the same tool call now works. The full cycle for each configuration change in the realm is to make the change, have the test agent call a tool, look for the expected entry in the session's deployment log, undo the change, and repeat the call successfully. The test agent is the one whose Keycloak user holds the role of every scope. Both the failing call and the confirming call need a new session and a vault credential with every scope.